**Reading an identity provider record from the shell**

To read one federation issuer (an external OIDC identity provider registered with the organization) from a terminal, send its `fdis_...` ID in the URL and a bearer credential in the `Authorization` header:

```bash
curl https://api.anthropic.com/v1/organizations/federation_issuers/$FEDERATION_ISSUER_ID \
    -H 'anthropic-version: 2026-10-21' \
    -H "Authorization: Bearer $ANTHROPIC_API_KEY"
```

Fill `$ANTHROPIC_API_KEY` with an `org:admin` OAuth access token, since an Admin API key is refused here. This request calls the Get Federation Issuer operation of the Claude API.